Saving dealers and consumers time on marketing, vehicle merchandising and routine communications is the goal behind one automotive company's use of generated content. That content is tailored, appears across a portfolio of software solutions, and comes from Claude running in Amazon Bedrock on AWS. The company is Cox Automotive, which Anthropic's customer case study calls the world's largest provider of automotive services and technology.